**Agent tasks on a Windows system**

File navigation, application control, user interface (UI) interaction and QA testing are examples of tasks that AI agents can carry out on Windows when a large language model is connected to the operating system. One open-source project listed in the Claude marketplace provides that connection by acting as an MCP server between the model and the OS. That project is Windows-MCP.